**Q: Exact regexes for keywords and strings in the data-explorer preview code?**

The example preview code in the data-explorer template of the Playground plugin for Claude Code highlights SQL by wrapping matches in `<span>` tags. SQL keywords are handled by this call:

```javascript
.replace(/\b(SELECT|FROM|WHERE|JOIN|ON|GROUP BY|ORDER BY|LIMIT)\b/g, '<span class="kw">$1</span>')
```

It covers eight keywords (SELECT, FROM, WHERE, JOIN, ON, GROUP BY, ORDER BY and LIMIT) and puts the captured group, `$1`, inside class `kw`. Single-quoted string literals use this one:

```javascript
.replace(/'[^']*'/g, '<span class="str">$&</span>')
```

Here `$&` reinserts the whole match, quotes included, inside class `str`. Both calls belong to one `.replace()` chain on the `sql` string, and the chain's result is assigned to the `innerHTML` of the `preview` element.